**Error code `parent_organization_required`**

`parent_organization_required` is one of the error codes of List RBAC Roles (`GET /v1/organizations/rbac_roles`) in the Claude API, and it comes with HTTP status 400. The code means that the endpoint serves only organizations belonging to a parent organization, while the calling organization belongs to none. It is delivered in `error.details.error_code`. The RBAC Roles API is also limited to Claude Enterprise organizations.